**Q: On my work laptop, Claude Code lists my MCP server as `✘ Blocked by enterprise managed policy`. Is that a network failure? What did I misconfigure?**

This status points to a policy, not to an unresponsive server. When `claude mcp list` shows `✘ Blocked by enterprise managed policy`, one of your organization's policies blocks that Model Context Protocol (MCP) server, and Claude Code won't connect to it.

Your next step is to ask your administrator which policy applies. Although it starts with the same `✘` mark, it differs from `✘ Failed to connect`, where the server didn't respond, and from `✘ Connection error`, where the connection attempt threw an error.